**An agent whose tool asks nothing extra of the cache**

A checklist for prompt caching in a tool-using Claude API agent usually covers things like toggled server tools, screenshots and toolset markers. One tool that adds no item to that checklist is memory. Because it is a standard client tool, it has no special interaction with the prompt cache, so a developer configures caching for a memory-equipped request by the ordinary rules: the prefix runs `tools` → `system` → `messages`, and a change at one level invalidates that level and everything after it.